Claude Mythos 5.2 (`claude-mythos-5-2`) calls for fresh measurement and review once a migration from Claude Mythos 5 is in place. Run the effort sweep, a comparison across effort levels, again on the new model. Establish new baselines for cost and for latency. Then go through the system prompts, skills and other instructions that came along from earlier models and review them.